Montgomery County Food Bank is a Claude for Nonprofits customer profiled in a Claude customer case study. It supplies food across Montgomery County, Texas, where roughly 120,000 people face food insecurity, according to the case study. Over the 12 months before the case study, its staff of 46 and more than 10,000 unique volunteers distributed over 12 million meals. The food reached people through three channels: partner agencies, mobile distributions and pantries.